The 1-hour prompt cache on the Claude API, an additional-cost alternative to the default 5-minute cache, is illustrated by two workloads. One is an agentic side-agent that takes longer than 5 minutes. The other is a long stored chat conversation in which the user generally might not respond within the next 5 minutes. Both are cases of a prompt likely reused less often than every 5 minutes but more often than every hour.